**Can I use tool search in batches and in Managed Agents?**

*We have a big tool catalog and three workloads on Claude Platform: live chat, overnight batch jobs, and a prototype on Managed Agents. I'd like Claude to look up tools on demand in all three. Is that possible?*

Two of the three are covered. The feature you want is the tool search tool, which lets Claude search your catalog and load only the definitions it needs. It is available on the Messages API (`/v1/messages`), which suits your live chat. You can also include it in Message Batches API requests, so the overnight jobs can use it too.

Managed Agents is the exception: the tool search tool is not available there, so plan the prototype without it.